`/research-equity`, from the partner-built LSEG Financial Analytics Plugin in Anthropic's financial-services repository, ends its workflow by synthesizing a report. The report presents six parts: a consensus estimates table, a historical financials summary, valuation metrics, price performance, the macro backdrop and an investment thesis summary. Among the valuation metrics, the forward price-to-earnings ratio uses the consensus estimate of earnings per share (EPS):

```
forward P/E = price / consensus EPS
```